**Q: Is running a slash command the only way to turn on an output style in Claude Code? I'd rather set it in a file.**

A settings file works too. Set the `outputStyle` key in `.claude/settings.local.json` to the style you want:

```json
{"outputStyle": "Explanatory"}
```

An output style is a saved set of instructions, stored as a markdown file, that changes Claude's role, tone, and output format. Setting `outputStyle` in `.claude/settings.local.json` is one of the ways to activate a style in Claude Code. The CLI alternatives are selecting one in `/config` or running `/output-style <style>`, and that last command needs Claude Code v2.1.269 or later.